Four reviewers share a contracts queue, and the sales team has noticed that the same clause gets waved through by one and rejected by another. Their lead, Sofia, has just finished a review with Claude Cowork in which she corrected several calls to match her standards.

She can keep those corrections. A plugin skill such as `/review`, from the Commercial Legal plugin, is a starting point: it can be customized with the team's own practices, or the work done can be saved as a new skill. She types:

```
Make what we've done in this task so far into a skill, or edit the /review skill with my feedback.
```

Once the customized `/review` carries the playbook, red-flag list and fallback positions, Sofia shares it. Every reviewer then scores contracts the same way, and the business sees a consistent first pass.